**Q: We're thinking of moving our MCP server to a different identity provider. Will every client have to register all over again?**

Clients that use a Client ID Metadata Document (CIMD) won't, provided the new provider supports CIMD. With CIMD, a Model Context Protocol (MCP) client's ID is an HTTPS URL hosting a JSON description of the client. The client can use that same ID with every authorization server that supports CIMD.

The authorization server you choose should support it, so look for this value in its metadata:

```json
"client_id_metadata_document_supported": true
```

Some products require you to enable CIMD or to list the client domains you accept. Pre-registered credentials behave differently: they belong to the authorization server that issued them and must never be used with another one.